Once the token and certificate Secrets exist, the MCP tunnel Helm chart (research preview on Claude Platform) still has to be told to use them. Start by downloading the chart defaults:

```bash
helm show values \
  oci://us-docker.pkg.dev/anthropic-public-registry/charts/mcp-tunnel \
  --version 2.1.0 > values.yaml
```

Five edits complete manual provisioning. Switch off automatic setup with `setup.enabled: false`. Point to the token through `external.tunnelTokenSecretName: mcp-tunnel-token` and to the certificate through `external.serverCertSecretName: mcp-tunnel-cert`. Put the tunnel's domain in `gateway.config.tunnel_domain`, and list each upstream MCP server under `gateway.config.routes` in that `values.yaml`.